Priya runs IT for an architecture firm on Claude Enterprise. She wants the drafting team limited to a few models, kept from choosing the heaviest thinking setting, and started fresh on the same model every time instead of whatever they used last.

All of this is set per role. She goes to Organization settings > Roles, selects the drafting role, and opens the Models tab. That tab holds five controls: model access, an optional effort cap per model, an optional role-level default model, the default effort level, and the "Always start with the default model and effort level" switch. Effort is how much thinking Claude applies to a response, and higher levels use more tokens.

When Priya later wants a setting to cover the whole firm rather than one role, she uses Organization settings > Models instead.